**If an API key has no `scope.workspace_id`, I can label it "default workspace" in my report, right?**

No, that label would be wrong. Claude API version `2026-10-21` changed how the Admin API reports an API key's workspace: `workspace_id` was removed, and `scope.workspace_id` replaced it. The new field holds the ID of the key's workspace, and that includes the default workspace. A default-workspace key therefore has an actual ID in `scope.workspace_id`.

The keys that lack the field are the ones scoped to the organization. A key scoped to the organization has no `scope.workspace_id` at all. For a report built on `2026-10-21`, group keys by the ID in `scope.workspace_id` when it is present, and keep organization-scoped keys out of the default-workspace group.